**Add Workspace To Service Account and archived objects**

Add Workspace To Service Account, the beta Claude API method at `POST /v1/organizations/service_accounts/{service_account_id}/workspaces`, does not operate on archived objects. If the workspace named by `workspace_id` is archived, the call returns HTTP 400. If the service account named by `service_account_id` is archived, the request is rejected, since archived service accounts cannot be added to a workspace.